**Approval prompts and refusals after the built-in check ends**

Once Claude Code's built-in safety check has ended, Claude Desktop on third-party (3P) with an LLM gateway handles the actions that it used to review in one of two ways. Tasks, scheduled tasks and sessions where Auto mode block rules are set get a refusal without a prompt. Otherwise, Code asks the user, who should read the action before choosing **Allow once**, since nothing has screened it; **Deny** ends the turn. The message that announces this state is **Auto mode can't check actions in this session**.